At a community theater, one coordinator handles both the subscriber newsletter and the social accounts, and he needs to gather the right numbers for a separate report on each.

Anthropic's Marketing plugin (knowledge-work-plugins repository) includes a `performance-report` skill that gives a metric list per channel. For an email channel report it lists emails sent, delivered and bounced, open rate, click-through rate, unsubscribe rate and conversion rate.

For a social channel report it lists impressions and reach, engagement rate (likes, comments, shares), follower growth, click-through rate and top-performing posts. Click-through rate is the one metric on both lists. For the newsletter, the coordinator also needs delivery counts and unsubscribes, and for the social accounts he needs follower growth and his best-performing posts.